**Q: I've spent ages teaching another AI assistant how I like to work, and I really don't want to start over with Claude. Can I bring any of that across?**

Yes. Claude lets you transfer memory between Claude and other AI services. You can import memories from other AI assistants into Claude, and the transfer works in the other direction too: you can export your Claude memory for backup or for migration to another service.

This memory transfer feature is experimental and still in active development. The Claude Help Center article "Importing and exporting your memory from Claude" covers best practices for it.